Prefix checking in Claude prompt caching runs automatically on a Messages API request that carries a `cache_control` breakpoint, the marker on a content block that ends a cacheable prefix. The system locates the longest prefix that an earlier request has already written to the cache. Because of this search, a single breakpoint at the end of the static content can be sufficient. The search matches only what prior requests wrote, so content that never sat at a breakpoint has no entry to find.